**Is the credential lookup order the same as before in PHP and Ruby?**

*I maintain both clients and build them with no arguments.*

For Ruby it is unchanged, and for PHP it is new. In the Anthropic SDK releases for API version `2026-10-21`, both clients stop at the first match when no credential is passed:

1. `ANTHROPIC_API_KEY`
2. `ANTHROPIC_AUTH_TOKEN`
3. `ANTHROPIC_PROFILE`
4. The workload identity federation variables
5. The active profile on disk

Earlier PHP versions had the last two swapped, trying the active profile ahead of federation. Ruby has a change of a different kind: an empty `ANTHROPIC_API_KEY` or `ANTHROPIC_AUTH_TOKEN` is now treated as unset. Previously, an empty `ANTHROPIC_API_KEY` hid the token and everything further down the list.